**Q: Does it matter how Microsoft Foundry is hosted if I want to drop Claude's effort for follow-up turns? I thought Foundry was Foundry.**

The hosting option changes the model list. The feature you want is per-message effort, a Messages API beta that sets a new level through a `role: "system"` message carrying `output_config.effort`. Microsoft Foundry (hosted on Azure) supports it on five models: Claude Opus 5.5, Claude Opus 5, Claude Sonnet 5.6, Claude Sonnet 5.5 and Claude Haiku 5.5. Microsoft Foundry (hosted on Anthropic) supports those five and five more: Claude Fable 5.2, Claude Fable 5.1, Claude Mythos 5.2, Claude Mythos 5.1 and Claude Opus 5.6. An app that needs per-message effort on Claude Opus 5.6, for example, fits the Anthropic-hosted option. The required beta header is `mid-conversation-output-config-2026-07-01`.